# Troubleshooting: deleting an environment on Claude Platform on AWS

**Symptom.** A call to the beta Delete Environment endpoint on Claude Platform on AWS returns an error instead of the `environment_deleted` confirmation.

**Check 1: look for an error code.** Open the response body and read `error.details.error_code`. Delete Environment has two codes of its own, `claude_code_key_creator_not_member` and `organization_on_hold`, and each comes with HTTP status 400. If neither is present, the failure may be one of the general HTTP errors, which any method can return.

**Check 2: compare the request with a complete one.**

```bash
curl https://aws-external-anthropic.$AWS_REGION.api.aws/v1/environments/$ENVIRONMENT_ID \
    -X DELETE \
    -H 'anthropic-version: 2026-10-21' \
    -H 'anthropic-beta: managed-agents-2026-04-01' \
    --aws-sigv4 "aws:amz:$AWS_REGION:aws-external-anthropic" \
    --user "$AWS_ACCESS_KEY_ID:$AWS_SECRET_ACCESS_KEY" \
    -H "x-amz-security-token: $AWS_SESSION_TOKEN" \
    -H "anthropic-workspace-id: $ANTHROPIC_AWS_WORKSPACE_ID"
```

`$AWS_REGION` occurs twice, in the hostname and in the `--aws-sigv4` string. The access key and secret key go to `--user` for SigV4 signing, and the session token travels in `x-amz-security-token`. This command has no bearer-token `Authorization` option.

**Check 3: see where the workspace is named.** On AWS the workspace ID is sent in the `anthropic-workspace-id` header. Google Cloud (Anthropic managed) does it differently and builds the project and workspace ID into the path (`/projects/.../locations/global/workspaces/.../invoke/v1/environments/...`). A command adapted from a Google Cloud script should lose those path segments and gain the header.

**Check 4: verify header names.** The endpoint defines three optional headers: `anthropic-version` and `anthropic-workspace-id`, which are strings, and `anthropic-beta`, which is an array of `AnthropicBeta` values. The complete AWS request above sends all three.